**The life of a plugin in Slack, from upload to retirement**

A plugin packages components such as skills, hooks, and MCP servers. Its path into Claude's Slack sessions, and out again, crosses two APIs and the claude.ai interface.

*Creation.* Uploading a plugin, and changing its contents later, happens in the Plugins API.

*Attachment.* A Claude Tag Bundle gives Claude tools in the Slack channels and workspaces it's attached to, and its plugin list determines which plugins it loads. The Claude Tag API manages that list. It suits teams that version-control their Slack plugins, deliver a plugin to a team from a pipeline, or need one to stop loading. The API is in beta under the header `experimental-claude-tag-2026-10-21` and is offered only to Claude Enterprise organizations. A caller needs the Claude Tag API prerequisites, an Enterprise Admin API key set as `ANTHROPIC_API_KEY`, and the Bundle's `capp_` ID.

*Operation.* Once the plugin is added, its hooks and MCP servers run in the sessions that use the Bundle. Attachment is thus a decision to run code.

*Retirement.* Taking the plugin out follows a set order. It's first deleted from any list a pipeline sends, which prevents the pipeline from restoring it. The admin then lists the Bundles, reads the plugins of each, and removes the plugin from those that hold it. Some Bundles can't be changed by the API, and when it refuses one, the admin removes the plugin from that Bundle in claude.ai. The other places where plugins are attached are cleared in claude.ai as well. A session already in progress might still keep the plugin after all of these steps.